**More data is better, so I let the analyzer read every transcript in my eval each round. Anything wrong with reporting the final score from that same set?**

Yes, that score will be overfit. In the `/claude-api hillclimb` workflow, the analyzer reads transcripts to propose changes to your Claude app, and by design it fixes the specific cases it sees. A gain on those cases doesn't show that the app improved on anything else.

Split the prompt set and report the score from cases the analyzer never read. By default, it reads only a train set, while a test set is scored every round and never opened. Small sets and cross-case metrics can skip the split, but their scores must be labelled directional.